**`content` in a streamed `user.message` event**

`content` is the field that holds the body of a `user.message` event, the event that represents a user's message in a Claude Managed Agents session. In Anthropic's sample event from the beta Stream Events endpoint on Amazon Bedrock, its value is an array of blocks. The sample array has a single text block, an object whose `type` is `text` and whose `text` key holds the words of the message.

```json
"content": [
  {
    "text": "Summarize claim 2291.",
    "type": "text"
  }
]
```